**Q: `tag_value_not_on_list` from the Claude API. How do I fix it?**

This HTTP 400 project tag error means the tag key accepts only two things: the active values on its list, or the value the project already has. What you sent is neither. Add the value to the key's list first, which the beta Add Project Tag Value endpoint does:

```
POST /v1/organizations/apps/project_tag_keys/{project_tag_key_id}/values
```

If the value is on the list but archived, that call leaves it archived, which you can confirm through `archived_at` in the response. An archived value must be made active again in claude.ai's settings. The error's `details` object is `BetaTagValueNotOnListErrorDetails`.